**Q: Our longtime Claude users know all the features by now. I assume they've also gotten good at spotting bad output?**

That assumption doesn't match Anthropic's findings. The AI Fluency Index uses the term Discernment for the set of behaviors around evaluating what Claude gives you back, and it found that Discernment doesn't grow with tenure and doesn't transfer from feature familiarity. Experience with Chat, Claude Code or Claude Cowork does appear to build Description skills, the ways of shaping Claude's output, but evaluation has to be taught deliberately. As Claude increasingly automates tasks formerly done by early career employees, intentional programs that teach people what good looks like will also be required. If your training time is limited, concentrate it on Discernment, and include your veterans.